**Counting jobs that no worker has taken yet**

Each Monday morning the analysts at Marcus's firm submit a burst of tasks, and he keeps a hand-made counter that goes up on submission and down when one of his worker processes grabs something. The counter drifts whenever a process restarts, so he no longer trusts it.

The Claude API reports this number directly. Its beta Get Queue Statistics endpoint, `GET /v1/environments/{environment_id}/work/stats`, returns a `BetaSelfHostedWorkQueueStats` object, and the `depth` field in it is the number of work items waiting to be picked up. Items that a worker has already polled but not acknowledged are counted in a separate field, `pending`.

```bash
curl https://api.anthropic.com/v1/environments/$ENVIRONMENT_ID/work/stats \
    -H 'anthropic-version: 2026-10-21' \
    -H 'anthropic-beta: managed-agents-2026-04-01' \
    -H "Authorization: Bearer $ANTHROPIC_API_KEY"
```

Marcus can drop his counter and read `depth` from the response instead.